**Questions and answers on media callbacks in the Zoom Video SDK for Windows**

The answers describe `IZoomVideoSDKDelegate`, the C++ interface through which the SDK reports events, as listed in the Windows API reference of the partner-built Zoom plugin in Anthropic's knowledge-work-plugins repository.

**Which callbacks report video and audio changes?**
For video there are `onUserVideoStatusChanged` and `onSpotlightVideoChanged`, both called with an `IZoomVideoSDKVideoHelper*` and a list of users. Audio mirrors this: `onUserAudioStatusChanged` and `onUserActiveAudioChanged` get an `IZoomVideoSDKAudioHelper*` and a user list.

**Can raw audio be tied to a participant?**
Only in `onOneWayAudioRawDataReceived(AudioRawData* data_, IZoomVideoSDKUser* pUser)`. The other two raw audio callbacks, `onMixedAudioRawDataReceived(AudioRawData* data_)` and `onSharedAudioRawDataReceived(AudioRawData* data_)`, have no user argument.

**Do both canvas failure callbacks explain why a subscription failed?**
No. `onVideoCanvasSubscribeFail` begins with `ZoomVideoSDKSubscribeFailReason fail_reason`, followed by `pUser` and `void* handle`. `onShareCanvasSubscribeFail` takes `pUser`, `void* handle` and `IZoomVideoSDKShareAction* pShareAction`, without a reason.

**Are there further video-related callbacks?**
The delegate declares `onMultiCameraStreamStatusChanged` and `onVideoAlphaChannelStatusChanged(bool isAlphaModeOn)`.

**What covers annotation, files and phone calls?**
Annotation has three callbacks: `onAnnotationHelperCleanUp`, `onAnnotationPrivilegeChange` and `onAnnotationHelperActived`, spelled exactly that way. File transfer uses `onSendFileStatus` and `onReceiveFileStatus`, each with a `const FileTransferStatus& status`. Phone events come through `onInviteByPhoneStatus` and `onCalloutJoinSuccess`, and the separate CRC group contains `onCallCRCDeviceStatusChanged`.